**The catalyst-calendar skill: purpose and shape**

Anthropic's GitHub repository anthropics/financial-services contains an equity-research vertical plugin, and one of its skills is named `catalyst-calendar`. A catalyst, in this setting, is an upcoming event that could move a stock, and a coverage universe is the set of companies an analyst follows. The skill builds and maintains a calendar of such events across that universe: earnings dates, conferences, product launches, regulatory decisions and macro events. Its stated purpose is to help prioritize attention and position ahead of events.

Six phrases are listed as triggers in the skill's description: "catalyst calendar", "upcoming events", "what's coming up", "earnings calendar", "event calendar" and "catalyst tracker".

The work is organized in five steps. The skill begins by defining the coverage universe, then gathers catalysts for each company, lays them out in a calendar view, writes a weekly preview, and finishes by producing the output.

That last step names three deliverables. The first is an Excel workbook holding the calendar view, with columns that can be sorted. The second is the weekly preview, written as an email or note in markdown. The third, an integration with Google Calendar, is optional.

The repository's README states that nothing in it constitutes investment, legal, tax or accounting advice. Its agents draft analyst work product for review by a qualified professional, and every output is staged for human sign-off.